**New to this. In the Cookbook's timed agent team, does each helper get its own stopwatch, and what do I get back at the end?**

The whole team shares one. In the Claude Cookbook's Python notebook "Multi-agent teams under latency pressure and budgets", `run_team` creates a single `Hub` (the run's inboxes, counts and log) and a single `TeamClock` (elapsed time plus any budget):

```python
hub, clock = Hub(), TeamClock(budget)
show_clock = latency_pressure or budget is not None
```

Agents see the clock only when latency pressure or a budget is set, so a default run shows none. A helper spawned later sees the team's elapsed time on its first turn, not 0s.

While running, `run_team` prints a progress line every `PROGRESS_EVERY` seconds. It returns the answer, the wall-clock seconds, per-agent tool-call counts and the full log.